Listing the output styles in Claude Code, or switching from one to another, can be done with a single slash command, and this holds even when the session is a cloud session, another headless session or one reached over Remote Control. Version 2.1.269 of Claude Code added the command for this purpose, written in the changelog as `/output-style [name]`.